Tobias is a backend developer writing a small internal script that reports details about one of his company's Claude keys. His first plan is to reuse the credential his chat application already uses, since it is sitting in his environment.

That plan needs checking first. The call he wants is Retrieve API Key, `GET /v1/organizations/api_keys/{api_key_id}`, which belongs to Anthropic's Admin API, and this endpoint requires an Admin API key. Before running the script, Tobias makes sure that the variable in the `Authorization` header holds an Admin API key for his organization:

```bash
curl https://api.anthropic.com/v1/organizations/api_keys/$API_KEY_ID \
    -H 'anthropic-version: 2026-10-21' \
    -H "Authorization: Bearer $ANTHROPIC_API_KEY"
```

The variable is named `ANTHROPIC_API_KEY`, but for this request its value has to be the Admin API key. `API_KEY_ID` is separate: it is the ID of the key being looked up.